Legora, a legal work platform powered by Claude, is available to buy through the Claude Marketplace. An organization that has an existing Anthropic commitment can apply that commitment to Legora. Under the heading "How to buy Legora," the listing tells prospective buyers: "Contact our team to find the right path for your organization."